An invoicing product has a shared helper, written long ago, that takes a .NET `HttpResponseMessage` and records details about it. Every outside service passes through that helper except Claude, because the developer assumed the Anthropic C# SDK keeps the object hidden.

It is available. A call made with the `WithRawResponse` prefix returns a raw response rather than a deserialized class, and that response has a `RawMessage` property holding the underlying `HttpResponseMessage`:

```csharp
var response = await client.WithRawResponse.Messages.Create(parameters);
var httpResponseMessage = response.RawMessage;
```

Here `client` is an `AnthropicClient` and `parameters` is a `MessageCreateParams`. The value in `httpResponseMessage` is what the old helper expects.

When only the status or the headers are needed, the raw response offers `StatusCode` and `Headers` directly. `RawMessage` is for code that wants the standard .NET object itself.